`age-keygen` is the command from the `age` encryption tool that creates the backup key used during an upgrade of self-hosted Claude Managed Agents. Its first run writes a private key file, and its second run, with `-y`, produces the matching public key file:

```bash
age-keygen -o cma-backup.agekey
age-keygen -y cma-backup.agekey > cma-backup.agepub
```

The key pair exists to encrypt the database dump taken before the new release starts, since that dump contains the entire session history as plain text. Create the pair only if you don't already have a backup key. The upgrade needs `age` version 1.4.0 or later.